`ANTHROPIC_API_KEY` set to an empty string is treated as absent by the Anthropic C# SDK v13 and by `fromEnv()` in the Java SDK v3, both of which use Claude API version `2026-10-21`. The same holds for `ANTHROPIC_AUTH_TOKEN`. In Java the rule also covers the `anthropic.apiKey` and `anthropic.authToken` system properties. This is a change for Java, where `fromEnv()` in v2 took the empty value and used it as the key or token.